Giving a Claude Managed Agent a tool that your application answers starts with describing it: a name, a description and an input schema, marked `"type": "custom"`. That dict goes in the `tools` list next to the agent's name, model and system prompt, and a `metadata` dict may be added. With the Anthropic Python SDK, all of these are arguments to the beta method `client.beta.agents.create`.

```python
find_notes = {
    "type": "custom",
    "name": "find_notes",
    "description": "Return stored notes, optionally filtered by tag.",
    "input_schema": {
        "type": "object",
        "properties": {"tag": {"type": "string", "description": "optional tag filter"}},
        "required": [],
    },
}
agent = client.beta.agents.create(
    name="cookbook-mongodb-notes",
    metadata={"anthropic_cookbook": "claude-cookbooks/cma-with-mongodb-atlas"},
    model="claude-haiku-5-5",
    system="Use the find_notes tool to fetch notes before answering.",
    tools=[find_notes],
)
```